To change one sentence in an agent's instructions, Olu's setup script first fetches the agent, copies out its current revision number and sends that number back with the edit. He is the only person who touches these agents, so the lookup is wasted work.

Claude Managed Agents (beta header `managed-agents-2026-04-01`) lets him drop it. `agents.update` treats the agent's current `version` as an optional concurrency key, a check against conflicting edits. Omit it and the update applies unconditionally, with the server incrementing the version. In Python:

```python
updated = client.beta.agents.update(
    agent_id,
    system="Summarize each invoice and list its due date.",
    betas=["managed-agents-2026-04-01"],
)
print(updated.version)
```

If other writers could edit the agent at the same time, he should supply `version`, since a mismatch then returns a 409. Coordinators that already list this agent in their `multiagent` roster keep using the old version until they are updated too.